Olu, a QA lead, has a validation script in his team's Claude Code plugin where one line chains several tests with "or". He wants to rewrite it in words without losing any test. Its shape is this:

```bash
if [ condition1 ] || [ condition2 ] || [ condition3 ]; then
  echo "Invalid" >&2
  exit 2
fi
```

For this shape, the plugin-dev hook migration guide (anthropics/claude-plugins-official) offers "Multiple Conditions → Criteria List". The bash `if` that joins conditions with `||` in a command hook's script becomes a numbered list inside a prompt hook, which an LLM evaluates:

```
"Check: 1) condition1 2) condition2 3) condition3. Deny if any fail."
```

Each condition gets its own number, and the closing sentence "Deny if any fail." states the outcome. Olu fills in each placeholder with a natural language description of one of his tests.